**Worked example: from a chart to cited findings with the Python Claude Agent SDK**

An analyst has a chart image and wants it interpreted, then checked against recent news. A fixed-step automation would need the searches defined upfront. An agent built with the Claude Agent SDK has no predefined workflow, so it can adapt to what the chart shows, follow leads, reconcile conflicting sources and stop once it has enough information.

Setup matches the Claude Cookbook's "one-liner research agent" guide of September 12, 2025: run `pip install -U claude-agent-sdk python-dotenv` and add `ANTHROPIC_API_KEY=your_key_here` to a `.env` file, which `load_dotenv()` loads.

```python
from dotenv import load_dotenv
from claude_agent_sdk import ClaudeAgentOptions, ClaudeSDKClient

load_dotenv()

PROMPT = """You are a research agent specialized in AI.
Always include source URLs as citations, formatted as markdown links."""

messages = []
async with ClaudeSDKClient(
    options=ClaudeAgentOptions(
        model="claude-opus-5-5",
        cwd="research_agent",
        system_prompt=PROMPT,
        allowed_tools=["WebSearch", "Read"],
        max_buffer_size=10 * 1024 * 1024,
        setting_sources=[],
    )
) as agent:
    await agent.query("Analyze the chart in research_agent/projects_claude.png")
    async for msg in agent.receive_response():
        messages.append(msg)

    await agent.query("Based on the chart analysis, search for recent news that provides context.")
    async for msg in agent.receive_response():
        messages.append(msg)
```

The `Read` tool handles the first request, since it lets Claude analyze images, PDFs and other visual content such as report charts, technical diagrams and screenshots. Images are base64-encoded in messages, so `max_buffer_size` is raised from its 1MB default to 10MB.

The system prompt specializes the agent. Here it fixes the citation format, and it could also set research standards, preferred sources or output structure. A financial analysis would warrant a different prompt than a tech news summary.